A direct HTTP request, such as cURL, is the way to check whether a customer is linked to a Claude Platform OAuth app (beta), even in a back end that otherwise uses the Anthropic SDK. Here the bearer token belongs to the app's operator service account:

```bash
curl "https://api.anthropic.com/v1/user_profiles/uprof_01HV9Z?oauth_app_id=clid_01ABcDeFgHiJkLmNoPqRsTuV" \
  -H "authorization: Bearer $ANTHROPIC_AUTH_TOKEN" \
  -H "anthropic-version: 2026-10-21" \
  -H "anthropic-beta: user-profiles-search-2026-08-30"
```

The call to `GET /v1/user_profiles/{id}` includes the app's client ID in its query string, and the SDK doesn't send the parameter for it, `oauth_app_id`.